Counts and project names, gathered into a small aggregate summary, are the only data sent out to write the report, while the mining of Claude Code transcripts and git history takes place locally. That account of data handling comes from the Claude plugin marketplace listing for Receipts, a plugin that generates a personal Claude Code impact report.